**Q: If I restart the "Ship Your First Managed Agent" dashboard, it reuses what it already made in the cloud, correct? And how do I tidy up when I'm done?**

Correct. The app in Anthropic's workshop saves resource IDs in the file `.sre-state.json` and reuses them, so a restart creates nothing new.

For tidying up, the repository includes `cleanup.py`. It removes only the cloud resources recorded in your own state file, which matters when a workshop room shares one API key. The README advises trying `--dry-run` first:

```bash
python cleanup.py --dry-run
python cleanup.py
```